To see which access grants depend on one identity provider, a developer at a home-aquarium supply shop downloads every grant in the Claude organization and filters them in a loop. One of them, left over from a product-description experiment, should also be retired.

The Claude Admin API can do the filtering. These grants are Workload Identity Federation (WIF) federation rules, each binding an issuer (a registered OIDC provider, `fdis_...`) to a service account. In the Python SDK, `list()` takes an optional `issuer_id`, and `archive()` takes a rule ID:

```python
client = anthropic.Anthropic()

rules = client.organization.federation.rules.list(
    issuer_id="fdis_01ABCDEFabcdef0123456789XY"
)
for rule in rules:
    print(f"{rule.id}: {rule.name}")

rule = client.organization.federation.rules.archive("fdrl_01ABCDEFabcdef0123456789XY")
print(rule.id, rule.archived_at)
```

Leaving out `issuer_id` lists rules without that filter. The archive call returns an object with `id` and `archived_at`. The client authenticates with an `org:admin` OAuth token from `ANTHROPIC_AUTH_TOKEN`.